The staging and production stacks of a meal-kit planner both run tunnel clients for one Claude Enterprise MCP tunnel, and a newly started client won't connect. Its log contains `relay reports this tunnel at capacity`.

That line means the client was refused at the tunnel's limit and is waiting. The developer makes room by stopping a tunnel client that isn't needed, here a forgotten staging one, and then keeps the total below the tunnel maximum. On a Helm install, another way is to lower `gateway.replicaCount` in `values.yaml` and apply the change.

If the team has to run right at the limit on Helm, the rollout strategy has to be changed as well. An older capacity line from a Helm pod that shows `2/2` under `READY` calls for none of this.